**The same agent starts fine in my unrestricted environment but gets rejected in the locked-down cloud one. What conflict should I look for?**

Compare two lists. In Claude Managed Agents (beta header `managed-agents-2026-04-01`), a cloud environment with `limited` networking applies its `allowed_hosts` to `web_search` and `web_fetch`. If an enabled web tool has an `allowed_domains` entry that isn't within `allowed_hosts`, creating the session fails with a 400 error. A session update that adds such an entry is refused the same way.

There are two fixes: add the host to the environment's `allowed_hosts`, or remove the entry from the tool's `allowed_domains`. When adding, remember that an `allowed_hosts` entry matches one exact host unless it starts with `*.`.